`run_id` values, which identify individual runs of a task in the TypeScript Agent SDK (v0.3.292 or later), have one property an app may rely on beyond matching. Compared as plain strings, the IDs of one task sort in the order its runs started, so a message that sorts before the displayed run comes from an earlier one. Apart from that comparison, the value is opaque. Some messages have no `run_id`, such as the `task_notification` that a resumed session emits to close a task started by the earlier process. Attribute those by `task_id`.

```typescript
function isLate(runId: string | undefined, shownRunId: string): boolean {
  return runId !== undefined && runId < shownRunId;
}
```